A consultancy's operations lead has colleagues who use Claude's chat and its Cowork sessions in the combined mode. She wants a daily view per person that still tells conversations apart from sessions.

The Claude API's beta organization Analytics API covers this with `BetaAnalyticsChatCoworkUnifiedMetrics`, which holds activity in Chat and Cowork unified for one user on one day. It has two parts: `chat` holds chat activity, and `sessions` holds Cowork session activity. She gives each part its own column.

Two related types carry a condition that she should note in her report. `BetaAnalyticsChatCoworkUnifiedChatMetrics` is chat activity recorded while members had Chat and Cowork unified turned on, and `BetaAnalyticsChatCoworkUnifiedSessionsMetrics` is Cowork session activity recorded under the same condition. Her column headings say so, because these figures describe use while the setting was on.